**Why a tool call ran even though the Claude Code hook exited 1**

Suppose a `PreToolUse` guard script in Claude Code ends with `exit 1` and no JSON, the command executes regardless, and `<hook name> hook failed` appears in the terminal transcript. Exit codes besides 0 and 2, combined with empty or plain-text stdout, don't stop the action, and neither does a script that couldn't be launched. Claude Code calls this outcome a non-blocking error. A failure does stop the action for certain hooks, among them those configured with `onFailure` set to `"block"`.